An event planner's comparison table lists venues in one column and their amenities in the other, and she would like each amenity bulleted inside its cell of the generated Word document.

In the `docx` JavaScript library, a paragraph becomes a list item by pointing to an entry in the Document's `numbering` config through its `reference` name and a `level`. The `docx-js.md` tutorial in the resume-generator demo of anthropics/claude-agent-sdk-demos uses this same pattern both in body text and inside a `TableCell`. Assuming a bullet list named `"bullet-list"` is defined in the config, the cell looks like this:

```javascript
new TableCell({
  width: { size: 4680, type: WidthType.DXA },
  children: [
    new Paragraph({ numbering: { reference: "bullet-list", level: 0 },
      children: [new TextRun("First bullet point")] }),
    new Paragraph({ numbering: { reference: "bullet-list", level: 0 },
      children: [new TextRun("Second bullet point")] })
  ]
})
```

Each paragraph in the cell is one bullet point.